**How to spot-check a signal audit workbook that Claude built**

A signal audit is a workbook tab showing which screening criteria, such as interview scores, actually predict success once base rates are taken into account. A base rate is how common an outcome is in the whole population being screened. Claude Opus 5.5 can build this tab from a CSV or XLSX export of your hiring pipeline during a session on Bayesian reasoning. Run the check below before you change any screening step because of what the audit says.

1. **Choose one figure from the audit.** The success rate behind your strongest signal is a good choice. Suppose the tab reports that your technical assessment moves the success rate from 8% to 34%; the 34% is the number to test.
2. **Go to the raw rows.** Open the export that you attached to the conversation, since the recount has to come from the original records.
3. **Recount by hand.** Work the figure out yourself from those rows.
4. **Compare the two numbers.** When your count agrees with the workbook, the remainder of that tab can be relied on.
5. **Report any difference.** When the numbers disagree, tell Claude which one is off. Claude rebuilds the calculation and shows its work.

A report for step 5 can be short: "The success rate for the technical assessment in the signal audit tab doesn't match my count from the raw export." Naming the specific figure is what Claude needs from you.